**We move crypto between our own wallets a lot. Through Claude Code, can I tune how TRES Finance runs its calculation, or set how cost basis carries over on one particular transfer?**

No on both counts, according to the tres-cost-basis skill in the TRES Finance plugin for Claude Code. The calculation engine (CostBasisCalculator, CostBasisManager) runs server-side. The skill can trigger it and read the results, but it cannot control the internal calculation flow, caching or S3 queue persistence. The carry-over of cost basis between wallets in internal transfers is automatic and not configurable per transaction via the API. For these questions, the skill tells Claude to direct you to the TRES Finance dashboard or suggest exporting the relevant cost basis report for offline analysis.